**Q: I recall plugin-dev having ready-made AskUserQuestion templates, with only one of them allowing multiple picks. Do I have that right?**

That's accurate. The command-development skill in Anthropic's plugin-dev plugin lists four common patterns for Claude Code slash commands that use AskUserQuestion, the multiple-choice question tool. Environment configuration offers Development, Staging and Production. Priority selection offers Critical, High, Medium and Low. Scope selection offers Current file, Current directory and Entire project. Feature selection is the only one that sets `multiSelect: true`, which allows several options to be chosen:

```markdown
Use AskUserQuestion:

Question: "Which features do you need?"
Header: "Features"
multiSelect: true
Options:
  - Authentication
  - Authorization
  - Rate Limiting
  - Caching
```